# On-call runbook: failed request or unusable reply?

This runbook covers a service that sends short classification questions to the Claude Messages API. First establish whether the API rejected the request or returned a response that failed the service's own answer check.

## The API rejected the request

Look at the last entry in `messages`. If it is an `assistant` message that the service wrote, the request has a prefill. Read the `message` in the 400 error, then match the case.

- **The model is not a Claude 4.5 or earlier model.** It doesn't take a prefill. Changing the API version won't fix this, because support follows the model. End `messages` with a `user` message.
- **Claude 4.5 or earlier, and the prefill has trailing whitespace.** Trim the prefill.
- **Claude 4.5 or earlier, and `output_config.format` is set.** Structured outputs and a prefill are incompatible, so remove one of them.

If every request to one model fails, check whether it is retired on your platform. Claude Sonnet 4.5 is retired on Anthropic-operated platforms, while partner-operated platforms retire models on their own schedules.

## The response arrived but is unusable

Branch on `stop_reason`.

- **`refusal`:** Claude declined to respond. The request can be retried on another model.
- **`max_tokens`:** The `text` block may be absent. Raise the limit and resend.
- **Any other value:** Send the request again, or report the failure.

## No error, but the `thinking` block is missing

On Claude 4.5 and earlier models, check for a prefill combined with `thinking.type` set to `enabled`. The API accepts that pairing and silently handles the request as if extended thinking were off. Drop the prefill if the service needs thinking.